When the author of a Model Context Protocol (MCP) server wants the model to know how the whole server should be used, such as which tool to call first, that guidance belongs in the `server/discover` result, in a field named `instructions` (protocol version 2026-07-28). Passing the text into the model's context is something the AI application can do. Because the model might never see the guidance, or might not act on it, it is the wrong place to enforce anything. Permission checks and limits go in the server's own code.